**Session went idle with `requires_action`. Is it finished?**

*Beginner here. My Claude Managed Agents session stopped producing output and shows idle with `stop_reason: requires_action`. Did it complete, or crash?*

Neither. It is blocked and waiting on your application. That stop reason means the session needs one of two events from you. The first is `user.custom_tool_result`, which provides the result of a custom tool call. The second is `user.tool_confirmation`, which approves or denies a tool call that paused for approval, either under `always_ask` or under `auto` when the server reached no determination. Work out which kind of call is pending, then send the matching event to `POST /v1/sessions/{id}/events`.